**Working in a folder that is not a git repository**

When Claude Code runs in a directory that is not under git, the security-guidance plugin, which has Claude check its own changes for vulnerabilities, loses two of its three layers. With no git state to compare against, the end-of-turn diff review and the commit review are skipped, and no message announces the skip. Only the check that matches patterns on each file edit can still run there. Getting the end-of-turn and commit reviews requires working inside a git repository.